**Roles required to add a Claude Tag workspace pairing**

Owner is the role a person needs in the Claude organization to add another workspace pairing after Claude Tag setup, and it is only half of the requirement. The same person must also be a Workspace Admin, or a Grid Org Admin, in the Slack workspace being added. A workspace pairing is the link that lets `@Claude` run in a Slack workspace or Enterprise Grid under that Claude organization.